After shipping a change that invalidates the Claude prompt cache, for instance a revised system prompt, check whether cache reads are holding at their earlier level. A drop means requests have stopped matching the cached prefix somewhere, and since the match is byte-exact, the cause can be very small. The Claude Platform feature that reveals where the prefix diverged is cache diagnostics.